**Review notes on a draft team guide to Claude errors**

A teammate drafted four tips about Claude error messages. Each one needs a correction.

**Draft: "When Claude summarizes a long chat, the old messages are gone."**
This is wrong. On paid plans with code execution enabled, Claude summarizes earlier messages automatically when context limits are approached, and the full chat history is preserved. Claude can reference that history even after summarization.

**Draft: "With summarization, the length limit error can't happen."**
The claim is too strong. A length limit error means a message exceeds the maximum input length allowed, and it still occurs in rare cases, such as a very large first message. The tip should list the remedies: split the content into smaller chunks and process them separately, summarize or extract key sections before sending, use Claude to identify the most relevant portions first, or start a new conversation.

**Draft: "If login fails, go straight to the status page."**
Three steps come earlier. For a generic error such as "There was an error logging you in," make sure you aren't on a VPN, disable active browser extensions, and clear the browser's cache and cookies. Check the status page for active incidents if the error persists after that.

**Draft: "Confirm capacity problems at status.claude.com."**
That check will show nothing about capacity. Capacity issues, which come from high system-wide demand on Claude's infrastructure, do not appear on the status page because they represent normal load management and not technical problems.